Fast mode made output token generation on Claude Opus 4.6 significantly faster, up to 2.5x as fast. Anthropic released it on February 7, 2026, and Claude API requests use it through the `speed` parameter. Three conditions applied at launch: the feature was a research preview, it carried premium pricing, and access went through a waitlist.